**Mounted GitHub repositories as untrusted input**

A mounted GitHub repository is a risky input for a Claude Managed Agents (beta) agent no matter which tools the agent holds. The recommended control is to mount only repositories you trust. One reason is skill loading: when the agent has the `read` tool, skills stored in the repository's `.claude/skills` directory become agent instructions. Nothing reviews them first, so whatever that directory contains reaches the agent as written.